**`__SYSTEM_PROMPT_DYNAMIC_BOUNDARY__` in the Claude Code CLI**

`__SYSTEM_PROMPT_DYNAMIC_BOUNDARY__` is a marker line for prompts given through the Claude Code CLI's `--system-prompt` or `--system-prompt-file` flags, where the prompt is one string. Placed alone on a line, it separates static text from per-request text:

```text
Triage instructions that are identical on every request.
__SYSTEM_PROMPT_DYNAMIC_BOUNDARY__
Customer plan: Enterprise.
```

Claude Code splits at the first such line into two blocks and removes that line. This requires Claude Code v2.1.275 or later. In the TypeScript Claude Agent SDK, prefer the array form of `systemPrompt`, which carries the boundary without a marker line.